**Q: I looked through Claude Code's integrations and saw Chrome, GitHub Actions, GitLab CI/CD, Code Review and Claude Tag, but no Notion or Linear. So I guess those just can't be hooked up?**

They can. Those named integrations aren't the limit of what Claude Code connects to. For a service that has no dedicated integration, you use MCP servers or connectors, and between them they let you connect almost anything.

Linear and Notion are both examples of services reachable this way, and so is Google Drive. The same route works for things that no vendor would ever list, such as your own internal APIs.